**`workflow_run.status_ended` covers every ending**

`workflow_run.status_ended` is sent however a workflow run finishes in Claude Managed Agents (beta), and no other `workflow_run.*` event of that run comes after it. A running run, meaning an active execution of the agent's multi-agent program, ends when the workflow completes, when it fails, when its lifetime passes, when the agent stops it, or when the session is archived. The event's `result` field tells you how the run ended.